The risk of an unfamiliar MCP server does not stay inside that server's own tools. Whatever it sends back, along with how it names and describes its tools, is read by the model and can sway what a Claude Managed Agents (beta) agent does elsewhere, up to running `bash` on the host of your self-hosted sandbox worker. For that reason this text is treated as untrusted input, and wrapping as custom tools is meant only for servers you run yourself or trust.